A travel-itinerary builder has a folder of trip-planning instructions for Claude. In the summary field at the top, the developer pasted 2,000 characters of notes wrapped in `<summary>` tags. A colleague suggests leaving the field blank instead.

Neither version meets the requirements for a custom Agent Skill on the Claude API. A Skill is a directory of instructions, scripts and resources, and its `SKILL.md` file has YAML frontmatter with `name` and `description`. Three rules apply to `description`: it must not be empty, it can hold at most 1,024 characters, and it can't contain XML tags. The pasted notes fail on length and on tags, and the blank field fails the first rule. A short, untagged sentence satisfies all three:

```yaml
---
name: trip-itinerary
description: Builds day-by-day travel itineraries from a list of cities and dates.
---
```